**Weighing savings against quality in research agents**

A product lead runs two Claude Opus 5.6 agents: one compiles market research briefs, and the other fixes bugs. To cut spending, she considers opening both system prompts with Anthropic's text for keeping research focused:

```text
Keep each tool output small. Use narrow search terms and print only the few lines or the one section you need. Widen only if the first look misses. The reader sees only your final answer, not your research, so anything you found and left out is lost to them.
```

In Anthropic's testing with Claude Opus 5.6, this text reduced needless research and cut cost by 10–33 percent on document and research tasks. Scores on web research and workflow evaluations dropped slightly, so she should verify quality on her own briefs. The bug-fixing agent should go without it, since the text isn't recommended for coding.